**An instruction that arrives ahead of the output**

The agent may start following a new instruction before it has read the script output that the instruction relates to. In Claude Managed Agents sessions with async tools (beta, header `managed-agents-2026-04-01`), this can happen when a client returns a call's result and sends the instruction along with it. The event with this timing is `system.message`, which can take effect first.